**Will retrying get past a 400 on a session that hit its spending cap?**

*Our client retries failed sends. One async tools session reached the budget we gave it, and every `user.message` since then comes back 400. Should I just back off longer?*

The fix is to change the budget, not the retry timing. Once a Claude Managed Agents (beta) session with async tools has reached its budget, the API rejects `user.message` events with a 400. Either raise the budget or remove it, then send the message again.

Check the units when you raise it. A Managed Agents budget's amount is in cents, so "500" is $5, and a figure entered as if it were dollars gives the session a hundredth of what you meant.